**Amending an MCP group's charter**

A charter amendment changes the charter of a working group or an interest group in the Model Context Protocol (MCP) project. It is proposed by a Lead (who leads a working group), a Facilitator (who leads an interest group) or a Core Maintainer. Core Maintainers approve the change, and it is then recorded in the charter's Changelog.